**Q: I'm fairly new to this, so bear with me. After upgrading my React Native app's Zoom Video SDK, I figured I should test everything from startup through teardown, and not stop once joining works. Is that the right idea, and is there an order?**

Yes, that's right. The Zoom plugin, a partner-built Claude plugin in Anthropic's knowledge-work-plugins repository, says in its React Native Video SDK version-drift guide to re-test the full lifecycle on an upgrade, in this order: init -> join -> media/helper calls -> leave -> cleanup. You initialize first, then join, then exercise the media and helper calls, then leave, and finish with cleanup. This lifecycle test is the third of five steps in the guide's upgrade checklist.